**Q: Our old integration capped reasoning with `budget_tokens`. What number should I put there for Claude Fable 5.2?**

None. The `budget_tokens` setting belongs to extended thinking, the manual thinking mode of earlier Claude models. Claude Fable 5.2 (`claude-fable-5-2`) has exactly one thinking mode, adaptive thinking, in which the model itself decides how much to think. That mode is always on, and you can't turn it off.

What you do control is depth, and the effort parameter is how you control it. Effort steers the model's decision about how much thinking a request gets. On the Claude API, Claude Fable 5.2 defaults to `high` effort, so that is the level you get when you leave the parameter unset.